**Q: I have an allow rule for `Edit`, yet in `"plan"` mode my Claude Agent SDK approval callback still fires on edits. Isn't an allow rule supposed to skip it?**

Not in this mode, and what you're seeing is the intended behavior. With the permission mode (`permission_mode` in Python, `permissionMode` in TypeScript) set to `"plan"`, Claude explores and plans. Edits made with Claude's file tools go to your `canUseTool` callback, the function your application supplies to approve tool calls, even when an allow rule matches them.

Choose `"plan"` when you want Claude to produce a plan first, for example during code review or before a large change. If you want file edits inside your working directories auto-approved, `"acceptEdits"` is the mode that does that.